**Cache reads on my Claude API calls suddenly dropped. Can I work out from the token count which part of the prompt changed?**

The count won't give you the location. A prompt cache read can land only on a position where an earlier request wrote a breakpoint, the point up to which a prompt is cached. So when the prefix breaks, `cache_read_input_tokens` collapses, often to zero, instead of stopping at the changed byte. The `usage` fields tell you that a break occurred and nothing more precise.

To find the exact point, diff consecutive request payloads with `cache_control` markers stripped, and look for the first divergence in the overlapping part. Alternatively, use cache diagnostics where your platform offers it. That opt-in feature compares requests server-side and names where they diverged.